**Q: What actually belongs in `CLAUDE.md` for Claude Code?**

Only what Claude couldn't work out from the code, since Claude Code loads this instructions file into every session. Four kinds of content qualify:

* How to confirm work: the exact test, typecheck and lint commands, plus how to run one test file.
* Misleading code: an old pattern that new code must not copy, or a directory that looks unused but isn't.
* Decisions outside the repo: the chosen error helper, how deploys work, what needs a migration review.
* Anything you've already corrected twice.

A file that follows this stays short:

```markdown
# Commands
- Install: pnpm install
- Run one test file: pnpm vitest run path/to/file.test.ts
- Typecheck: pnpm tsc --noEmit

# Conventions
- Use the error helpers in src/lib/errors.ts, never throw raw strings
- src/legacy/ is still live but don't copy its patterns into new code

# Gotchas
- Integration tests need DATABASE_URL set, see .env.example
```